Slow work inside a Zoom Team Chat webhook handler, such as awaiting a language model call before replying, delays the response that Zoom is waiting for. This handler shows the pattern to avoid:

```javascript
app.post('/webhook', async (req, res) => {
  await slowLLMCall();  // May timeout!
  res.status(200).json({ success: true });
});
```

Sending the 200 status first and handling the event asynchronously afterward solves the problem. The Zoom plugin's Team Chat webhook guide, in anthropics/knowledge-work-plugins, lists the symptom as "Webhooks timeout" and the cause as "Slow response".